# Worked example: getting an EKS cluster ready for Claude Managed Agents sandboxes

A platform team wants the self-hosted sandboxes of Claude Managed Agents on Amazon EKS. Each session will run as one gVisor pod, managed by the Agent Sandbox controller (kubernetes-sigs/agent-sandbox).

The team starts with the nodes. It creates a node group for sandboxes, installs gVisor's `runsc` there and registers it as a containerd handler under the name `runsc`. The group gets `cma.anthropic.com/sandbox-node=true` as both a label and a taint. For networking the team enables network policy on the VPC CNI; Cilium would also have met the requirement that NetworkPolicy be enforced.

The controller comes next. Only GKE has it as an add-on, so EKS needs the upstream controller with its extensions, installed once and ahead of the chart. A cluster administrator checks out anthropics/anthropic-cli at `sandboxes-v<version>`, the tag of the sandboxes release being installed, and runs:

```sh
sh sandboxes/kubernetes/install-agent-sandbox.sh --context CONTEXT
```

The script fetches the Agent Sandbox release's manifest and would refuse it if its SHA-256 differed from the recorded value. It then applies the manifest with the controller image pinned by digest and allows up to three minutes for the controller to start. The administrator's machine needs `kubectl`, `curl`, `awk`, `mktemp`, `tr`, and either `sha256sum` or `shasum`.

Last is the Helm chart `cma-sandboxes`, published by that same release to `oci://us-docker.pkg.dev/anthropic-public-registry/sandboxes/charts/cma-sandboxes`. The settings file says `platform: eks`, so the chart registers the `gvisor` RuntimeClass against the new node group. The Helm release serves one environment and gets a namespace to itself.